# Design Note: What Each Call Sees in the Evaluator-Optimizer Recipe

In the Claude Cookbook evaluator-optimizer recipe (Python, December 2024), a generator LLM call writes a solution and an evaluator LLM call reviews it. This note traces which information reaches each call and which reaches the caller.

## The generator

`generate(prompt, task, context="")` joins its instructions, an optional context and the task. An empty context is left out.

```python
full_prompt = f"{prompt}\n{context}\nTask: {task}" if context else f"{prompt}\nTask: {task}"
response = llm_call(full_prompt)
thoughts = extract_xml(response, "thoughts")
result = extract_xml(response, "response")
```

Here `llm_call` sends the prompt and `extract_xml` reads a named tag. The function returns `(thoughts, result)`. The value called `result` comes from the `<response>` tag.

## The evaluator

`evaluate(prompt, content, task)` receives the original task along with the candidate answer, so the review can compare the two.

```python
full_prompt = f"{prompt}\nOriginal task: {task}\nContent to evaluate: {content}"
```

It returns `(evaluation, feedback)`, taken from the `<evaluation>` and `<feedback>` tags. The `loop` function passes `result` as `content`, which means the evaluator sees the current answer but neither the generator's thoughts nor earlier attempts.

## The two records

After each generation, `loop` appends to two lists:

```python
memory.append(result)
chain_of_thought.append({"thoughts": thoughts, "result": result})
```

| List | Holds | Goes to |
|---|---|---|
| `memory` | each generated result | the generator, as retry context |
| `chain_of_thought` | a dict of thoughts and result per attempt | the caller, with the final result |

The generator's earlier thoughts are therefore never fed back to it. They are kept in `chain_of_thought`, where the caller can read how each attempt was planned. Evaluator feedback is stored in neither list. `evaluate` prints it, and `loop` uses it for the next generation.